Hooks in Claude Desktop on 3P run at set points in a session. A hook can, for example, log each prompt or block a tool call. Administrators have two kinds of control over them. They can deploy a hook so that it runs for every user, and they can turn off the hooks that users add on their own.